Lena saved a script as `/etc/claude/session-wrapper.sh` and made it executable, expecting it to run ahead of every Claude Code cloud session on her company's Linux host. Sessions start normally, but her script's setup never happens.

She hasn't yet told the runner where the script is. In Claude Code self-hosted environments, a public beta on Team and Enterprise plans, the runner is the process that executes sessions on your infrastructure, and a wrapper script is what it starts in place of the Claude Code binary. You name the wrapper when you start the runner, either with the `--exec-path` flag or with the `SELF_HOSTED_RUNNER_EXEC_PATH` environment variable. With the flag, Lena's command becomes:

```bash
claude self-hosted-runner --environment-secret-file /etc/claude/environment-secret --base-dir '<writable-dir>' --exec-path /etc/claude/session-wrapper.sh
```

She replaces `<writable-dir>` with the runner's base directory. The wrapper itself should finish with `exec "$CLAUDE_RUNNER_CLAUDE_BIN" "$@"`.